An auction house keeps two projects: a bidding application, where one HTTP client serves both the Claude calls and a currency-rate feed, and a small lot-description package that partner galleries install. Both are moving to the `anthropic` Python SDK 1.x, which uses `httpx2` in place of `httpx`, and they call for different treatment.

The application suits `httpx2.alias_httpx()`, which makes `import httpx` resolve to `httpx2` process-wide. It is the better choice than import edits when clients, transports or exception types are shared between the SDK and other `httpx` code, or when tracing, APM or HTTP-mocking tools patch `httpx`.

```python
# first lines of the bidding application's entry point
import httpx2

httpx2.alias_httpx()
```

The package is a library and must not make that call on its import path on behalf of its users. Its maintainer edits the imports there so SDK-bound objects come from `httpx2`.